Appending every thinking delta's text to the current block works only if that block has a text field, and one kind of block in a Claude API stream has none. When part of Claude's reasoning is redacted for safety, the block consists of encrypted data without text, yet token-estimate events can still follow its start. Developers who build blocks from raw events themselves need to handle this case once they enable the `thinking-token-count-2026-05-13` beta header. The events are `thinking_delta` events with `estimated_tokens`, and the block type is `redacted_thinking`.